Both writes and reads from Anthropic's systems reach a bucket that an organization supplies as customer-owned storage under Enterprise Frontier Safeguards on Claude Platform. The reads let Anthropic run automated safety monitoring, which checks prompts and responses for misuse. The content that these systems put into the bucket, and retrieve from it afterward, is the organization's Sealed Safety Data.